# Troubleshooting: no Transcript exists for requests sent in a batch

**What you see.** Your workspace uses Enterprise Frontier Safeguards (EFS), the beta Zero Data Retention (ZDR) offering with customer-owned storage. Your team tries to review requests submitted through the Batch API and finds nothing to read.

**Why it happens.** A Transcript is the readable copy of a prompt and response, and batches have none. Your team therefore cannot review batch requests.

**A related limit.** Batches are also ineligible for ZDR. Anthropic stores the prompts and responses of a batch outside your bucket for up to 29 days. Batch API support is partial to begin with, since some organizations cannot use it at all in an EFS workspace.

**What to do.** Send each request individually through the Messages API. That option is open whether or not your organization can use batches, and EFS covers Messages API requests in an EFS workspace for any model.

**Other data to check.** Batch API results belong to a wider group that EFS leaves uncovered: data that Claude Platform features store for their own use. The exclusion holds even when the feature is used within a Messages API request. Look for these in the same workload:

- Code execution containers.
- Files API uploads.
- Claude Managed Agents sessions. These run in some EFS workspaces only, and they do not qualify for ZDR, because Anthropic stores each session's data, including its prompts and responses, outside EFS coverage.